With `@beta_async_tool`, a Python SDK decorator imported from `anthropic`, an async function becomes a custom tool implementation for a self-hosted worker in Claude Managed Agents (beta). A custom tool is one that your own code runs. The function below takes an order ID, returns a string and describes its lookup in a docstring:

```python
from anthropic import beta_async_tool


@beta_async_tool
async def get_order_status(order_id: str) -> str:
    """Look up an order in the internal fulfillment system by order ID."""
    return f"Order {order_id}: shipped"
```

The body executes on the worker host and may call anything that the sandbox can reach.